During code review on a PHP fleet-maintenance assistant, someone suggests putting the workspace ID into the client's `extraHeaders`, since the API key isn't scoped to one workspace. The assistant also uses the SDK's tool runner to look up vehicle records.

In the Claude API PHP SDK, that suggestion fails where the tool runner is involved. The tool runner and the Managed Agents methods send their own `extraHeaders`, which replace the client's, so an `anthropic-workspace-id` header placed there is lost on those calls. A middleware's header does reach them:

```php
use Anthropic\Client;
use Psr\Http\Message\RequestInterface;
use Psr\Http\Message\ResponseInterface;

$workspaceMiddleware = function (RequestInterface $request, callable $next): ResponseInterface {
    if (!$request->hasHeader('anthropic-workspace-id')) {
        $request = $request->withHeader('anthropic-workspace-id', 'wrkspc_...');
    }

    return $next($request);
};

$client = new Client(requestOptions: ['middleware' => [$workspaceMiddleware]]);
```

Passing `workspaceID:` on each `create()` call is the other supported route.